`[1 of 3 attachments did not arrive]` is an example of the note Claude Code adds to a message sent over Remote Control, the feature for driving a local session from a phone or browser. The note stands in for attached files that couldn't be downloaded to your machine. The message itself is still delivered: Claude receives its text along with whichever files did download.